Measuring how well entities and relations were pulled out of text requires a reference set of correct answers. In Anthropic's claude-cookbooks repository, that reference is a hand-labeled gold set kept at `capabilities/knowledge_graph/data/sample_triples.json`. Precision, recall and F1 are computed against it, once for entities and once for relations. The component that does this scoring is called the Knowledge Graph Extraction Evaluation.